On Amazon Bedrock, Claude Managed Agents sessions are billed by AWS. Anthropic's published Managed Agents rates, including the $0.08 USD per session-hour charge for runtime, do not apply there. Bedrock is also an exception in terms of availability: among partner-operated cloud platforms, it is the single one on which Managed Agents can be used.